A platform architect is generating typed classes for an integration in which Claude operates a mouse and keyboard. She wants to know whether settings are defined once for every action or whether individual actions have their own.

The Claude Messages API defines config override objects for individual actions of the computer toolset. They include:

- `ComputerHoldKeyConfig` for `hold_key`
- `ComputerKeyConfig` for `key`
- `ComputerLeftClickConfig` for `left_click`
- `ComputerLeftClickDragConfig` for `left_click_drag`

Each object holds the config overrides of the action it is named after. These are separate types from the input objects. `ComputerKeyInput`, for example, describes which key to press in one call, while `ComputerKeyConfig` holds `key`'s config overrides. She should also keep `ComputerLeftClickConfig` and `ComputerLeftClickDragConfig` apart in her classes, because the similar names belong to two different actions.